**Q: I'm new to private equity and about to try the returns-analysis skill from anthropics/financial-services. What purchase and debt numbers should I have ready?**

The skill tells Claude to ask you for these figures or extract them from prior analysis. On the entry side, it wants entry EBITDA (earnings before interest, taxes, depreciation and amortization) on an LTM (last twelve months) or NTM (next twelve months) basis. It also wants the entry multiple, expressed as EV / EBITDA where EV is enterprise value, along with enterprise value itself, net debt at close, equity check size, and transaction fees and expenses.

For financing, prepare senior debt as a multiple of EBITDA with its rate and amortization, any subordinated or mezzanine debt, total leverage at entry as a multiple of EBITDA, and the equity contribution.